Over three days, the agents behind a genealogy site drafted dozens of family-tree reports and saved them in their working folders. The developer now has to put the database back to last Friday's copy, and she assumes the drafts will survive because she switched off automatic tidying.

They won't. In a database restore of self-hosted Claude Managed Agents, the step that starts the sandboxes permanently deletes the `/workspace` files of every session created since the backup. Turning idle cleanup off does not prevent this deletion.

She needs to copy the drafts before that step, saving each session's `/workspace` to its own `.tar` file. On Kubernetes, with the environment's namespace after `-n`:

```bash
SANDBOX=<sandbox-name>
kubectl -n cma exec "$SANDBOX" -c worker -- tar -C /workspace -cf - . > "$SANDBOX.tar"
```

Running `tar -tf` confirms that the expected files are inside. An agent wrote them, so she treats them as untrusted.